Copying `new Anthropic()` from a colleague's TypeScript file into a Java service got a shipping-label developer nowhere. The client, the object through which code calls the Claude API, is constructed differently in each Anthropic SDK. In Java it comes from `AnthropicOkHttpClient`:

```java
import com.anthropic.client.okhttp.AnthropicOkHttpClient;

var client = AnthropicOkHttpClient.fromEnv();
```

The forms across the SDKs are:

- Python: `anthropic.Anthropic()`
- TypeScript: `new Anthropic()`
- C#: `new AnthropicClient()`
- Go: `anthropic.NewClient()`
- Java: `AnthropicOkHttpClient.fromEnv()`
- PHP: `new Client()`, after `use Anthropic\Client;`
- Ruby: `Anthropic::Client.new`

Python and TypeScript name the class `Anthropic`, C# names it `AnthropicClient`, and PHP and Ruby use `Client` inside the `Anthropic` namespace. Java uses the static `fromEnv()` method instead of `new`. With the client in hand, the developer sends a Messages API request through `client.messages().create(...)`.